**Tailing a Claude Managed Agents session in Java: I only want the agent's words on screen. What do I filter on and unwrap?**

Filter on `event.isAgentMessage()`, then unwrap three layers. `event.asAgentMessage().content()` holds the message's blocks. `block.text()` returns an optional text block. That text block's own `.text()` returns the string to print:

```java
for (var event : stream) {
    if (event.isAgentMessage()) {
        event.asAgentMessage().content().forEach(block ->
            block.text().ifPresent(textBlock -> System.out.print(textBlock.text())));
    }
}
```

The two `text()` calls differ: the first yields an optional, so it is handled with `ifPresent`, and the second yields the string. `stream` comes from the beta call `client.beta().sessions().events().streamStreaming(session.id())`, and direct iteration needs Anthropic Java SDK 3.3.0 or later. A complete loop also answers paused tool calls and handles idle events.